**Operations in the Claude API's Federation endpoints**

The Federation endpoints of the Claude API manage workload identity federation through three resource groups. Federation issuers support five operations: create, list, get, update and archive. Federation rules support those same five. Federation rule workspaces, meaning the workspaces attached to a rule, support three operations: add, list and remove. All of these operations require an OAuth access token with the `org:admin` scope.